The brief from a co-working space's manager is vague: "an assistant our staff can ask for anything." The developer wonders whether to give the Claude agent internet access just in case. In Claude Managed Agents, the web tools `web_fetch` and `web_search` should have `enabled` set to true only when the job as described needs the web. A general-purpose or open-ended job such as this one keeps them off, and the developer tells the manager how to switch them on.

In the PHP SDK (1.0.0+), the setting lives in the `configs` array of `BetaManagedAgentsAgentToolset20260401Params::with()`:

```php
use Anthropic\Beta\Agents\BetaManagedAgentsWebFetchToolConfigParams;
use Anthropic\Beta\Agents\BetaManagedAgentsWebSearchToolConfigParams;

$configs = [
    BetaManagedAgentsWebFetchToolConfigParams::with(enabled: false),
    BetaManagedAgentsWebSearchToolConfigParams::with(enabled: false),
];
```

Should the manager later describe a job that depends on the web, for example comparing the published rates of nearby venues, `enabled: true` on those entries becomes the right setting.